Should agents only look at the code of a parking meter payment backend, or also write to it? Its owner wants to start with looking, then open up writing later.

In self-hosted Claude Managed Agents, the choice is the `git.allowed_push_refs` setting in the settings file. Leaving it out makes access read-only:

```yaml
git:
  allowed_hostnames:
    - github.com
```

Adding it lets agents push to the branches it lists:

```yaml
git:
  allowed_hostnames:
    - github.com
  allowed_push_refs:
    - refs/heads/agent/
```

The owner applies the change after each edit. Write access includes force pushes, which can erase a branch's history, on every allowed branch. Only the Git host can block a force push, so any important branch needs its protection configured on the host itself.